**Two profiles for leaving the Enterprise Admin Console**

The Enterprise Admin Console stops supplying a Claude Desktop device's configuration when an administrator deploys one of two profiles. The first, for MDM or bootstrap delivery, is your earlier profile with `deploymentMode` set to `3p` and `disableDeploymentModeChooser` set to `true`. The second is a profile of standard Claude Desktop keys, with `forceLoginOrgUUID` set to the ID of the organization that users move to. Keep the restricting key in the profile afterward; without it, devices on Claude Desktop 2.37337.0 or later go back to the console's configuration at the next launch.